Keep a paused response in your local history, because you may need to send it back. If the attempt to resume it on a Claude message thread (beta feature of the Messages API for server-kept conversations, header `message-threads-2026-08-12`) fails with a 404, the server can't continue the thread and your copy is the basis for recovery. Put all earlier messages and the paused response into a new create request. This recovery is called a replay, and here it follows a `pause_turn` response whose empty-`messages` continue request got the 404.